`client.Beta.Messages.Create` is the Anthropic C# SDK's path for beta features of the Claude API, meaning anything behind an `anthropic-beta` header. It works with types from `Anthropic.Models.Beta.Messages`, replacing the non-beta pair `client.Messages.Create` and `Anthropic.Models.Messages`. The request keeps the same overall shape. In this code, `<beta-flag>` is a placeholder for the feature's flag.

```csharp
using Anthropic;
using Anthropic.Models.Beta.Messages;

AnthropicClient client = new();

var response = await client.Beta.Messages.Create(new MessageCreateParams
{
    Model = "claude-opus-5-6",
    MaxTokens = 4096,
    Betas = ["<beta-flag>"],
    Messages = [ new BetaUserMessageParam { Content = "..." } ],
});
```